**Does prompt caching store prompts?**

Prompt caching on the Claude API's `/v1/messages` endpoint stores neither your prompts nor Claude's outputs. What it holds are KV cache representations and cryptographic hashes, kept in memory for the cache's time to live (TTL) and promptly deleted after expiry. In the Messages API the feature is marked "Yes" for HIPAA readiness and for zero data retention, covering Legacy ZDR and the beta Enterprise Frontier Safeguards ZDR. Under Legacy ZDR, that "Yes" reaches a Covered Model (one that otherwise requires 30-day retention) only if your organization qualifies.